What a Claude for Legal skill should say, and what it should leave out, depends on plugin-level context: a decision-posture statement, shared guardrails, an integrations table and a practice profile. Contributors to anthropics/claude-for-legal are therefore asked to review that context before they change any skill within a plugin. All four items are found in one file, the plugin's own `CLAUDE.md`.